# How the Zoom Plugin's Caption Listener Passes Text to an Application

The Zoom plugin (`partner-built/zoom-plugin` in the `anthropics/knowledge-work-plugins` repository) includes a C++ example of closed captions and live transcription for the Windows Meeting SDK. Its central class, `ClosedCaptionControllerEventListener`, derives from `ZOOMSDK::IClosedCaptionControllerEvent` and receives caption events from the SDK. The implementation file declares `using namespace ZOOMSDK;`.

The constructor keeps two optional callbacks as members, and each defaults to `nullptr`:

```cpp
ClosedCaptionControllerEventListener::ClosedCaptionControllerEventListener(
    TranscriptionCallback onTranscription,
    CaptionCallback onCaption
) : m_onTranscription(onTranscription), m_onCaption(onCaption) {}
```

Each callback serves one kind of text. Manual closed captions, typed by a person the host assigns, arrive at `onClosedCaptionMsgReceived(const zchar_t* ccMsg, unsigned int sender_id, time_t time)`. When `ccMsg` is not null, the handler wraps it in a `std::wstring`, prints the UTF-8 form after `[CC]`, and calls `m_onCaption(wstr, sender_id)` if that callback was supplied.

Live transcription, the SDK's automatic speech-to-text, has two handlers. `onLiveTranscriptionMsgInfoReceived` prints complete messages after `[Transcription]` and calls `m_onTranscription(wstr, speakerId)` when that member is set. `onOriginalLanguageMsgReceived` prints the untranslated text after `[Original]` and invokes neither callback, so the original wording goes only to the console.

Other handlers forward nothing. `onStartCaptionsRequestReceived(ICCRequestHandler* handler)` carries the comment "Host can approve or deny here", but the example's code only prints "Caption start request received" and makes no decision on the request.